**We already run MedSpaCy. What do the clinical-note-extract rules add, and would the output line up with ours?**

The README for clinical-note-extract, a skill in Anthropic's experimental Claude for Healthcare plugin, locates the rules' value in two things.

One is assertion-axis normalization: findings are recorded on the ConText three-axis model of `presence`, `temporality` and `experiencer`. According to the README, that model is what cTAKES, MedSpaCy, Comprehend Medical and Google Healthcare NLP all emit, so the skill's output joins with theirs.

The other is procedural enforcement, which covers one-note refusal (concatenated notes are refused), span citations (verbatim text for each value) and parametric-leak suppression (for example, not emitting a drug class that the note doesn't state). The README calls this the stable pattern in its eval results.